**Block everything, then allow two names**

Henrik administers Claude Desktop on third-party inference for a shipping brokerage. He prefers to switch off every tool by default and turn on only those he has reviewed. Brokers report that Claude reads their Gmail messages but won't fetch the attached rate sheets.

His `toolPolicy` for the managed Gmail MCP server sets the wildcard `"*"` to `"blocked"` and allows tools by name, and his list includes `get_message` only. Under that kind of policy, attachment downloads need two tools allowed: `get_message` and `download_gmail_attachment`. The second is the tool that Claude Desktop 19.56994.0 or later adds to Google's Gmail server for opening and saving attachments of up to 12 MB each.

Allowing only `download_gmail_attachment` would fail too, because the `get_message` rule also applies to the download and the stricter rule decides. Henrik allows both names.